**Q: Our Claude apps gateway dies on boot whenever Postgres comes up a little slower than it does. What can we tune?**

Claude Code 2.1.274 (September 17, 2026) made three changes for this. First, it added `store.connect_timeout_seconds` to the Claude apps gateway config, which lets you lengthen the Postgres connect timeout beyond its default of 5 seconds.

Second, the gateway began trying its first Postgres connection up to three times before exiting, so a database that became reachable a few seconds late no longer failed the boot.

Third, the boot error for an unreachable database was improved to point to `store.postgres_url` and the configured timeout. If boots still fail on that version, check the URL the error points to and raise `store.connect_timeout_seconds`.